**`pause_turn`, `tool_use` and the advisor definition**

`pause_turn`, or `tool_use` in the same turn, can leave a call to the Claude API's advisor tool pending, meaning not yet resolved. The advisor tool (beta `advisor-tool-2026-03-01`) lets the request's model consult another model. For as long as such a call is pending, the follow-up request has to keep the advisor in `tools`, because a request without it returns a 400. This differs from a history that merely contains `advisor_tool_result` blocks, which are not an error when the beta header is still sent.